Even in a Slack channel with nothing connected, neither Google Drive nor Notion nor Confluence, you can still find out what the team decided and when. Send a message like `@Claude what did this channel decide about the retention policy, and when?` in that channel. Claude Tag builds the reply from the channel's own history together with its memory, so no connection is required.